On Monday, an operations manager opens claude.ai/code to check her team's recurring Claude jobs and cannot find the calendar she used to scan. She assumes she has lost a permission or clicked into the wrong page.

She is in the right place. Claude Code 2.1.271 (September 14, 2026) changed the Routines page in Claude Code on the web to a new layout and removed its calendar view. The page was reorganized into two tabs, Yours and Templates, and routines appear as two-column cards that show run status.

To see how her routines are doing, she opens the Routines page on claude.ai/code and reads the run status on the routine cards. Any team instructions that point people to the calendar view should be rewritten around the Yours and Templates tabs.